Keenan runs an overnight job in Rust that asks Claude to draft summaries of court filings. Now and then a turn ends before it is finished, so he wrote his own loop that notices the early stop, counts attempts and tries again.

The Anthropic SDK for Rust has client support for this. Version 0.5.0, released on 2026-12-22, added `beta_max_resumes` and `beta_resume_if` to the client, and these resume a turn that stops early. Keenan can look at them as the replacement for his hand-made loop. Both carry the `beta_` prefix in their names.

His job also streams its responses, and one more 0.5.0 change concerns that path: the beta streaming accumulator began building `incomplete_content`. To get the two client additions and the accumulator change, Keenan upgrades the Rust SDK to 0.5.0.